**Someone cleaned up our repo and deleted an `anthropic_federation_rule` block that's still in use. With the block gone, isn't its protection gone too?**

No. The Anthropic Terraform provider reads `deletion_protection` from state, so the setting still applies after the resource block is removed from the configuration. If protection was on, which is the default, the plan that would destroy the rule fails and nothing is destroyed. Running `terraform destroy` against a protected resource ends the same way.

Your expectation fits Terraform's `lifecycle { prevent_destroy = true }`, which doesn't keep protecting a resource once its block is deleted. The provider's argument differs from it on exactly this point.